**`client.skills.list(source="anthropic")` with a print loop (Python)**

`client.skills.list(source="anthropic")` calls the Skills API from the Python SDK and returns the Agent Skills that Anthropic manages. In the code below, `client` is an SDK client set up earlier in the script.

```python
skills = client.skills.list(source="anthropic")

for skill in skills.data:
    print(f"{skill.id}: {skill.display_name}")
```

The loop prints each Skill's `id` and `display_name`. The Skills shown are `pptx`, `xlsx`, `docx` and `pdf`.